A bug report for a web-based chord-progression helper quotes only the first half of a Claude API 401: `CORS requests are not allowed for this Organization`. The maintainer asks the reporter to paste the rest, and for good reason.

This 401 occurs when a request comes straight from a browser and an organization or workspace setting blocks such requests. The message continues in one of two ways, and the ending identifies the kind of setting:

- `because of custom retention settings` appears only for data retention arrangements, such as zero data retention (ZDR).
- `because of its settings` appears for every other setting that blocks browser requests.

Neither ending points to a bad credential, and the remedy is the same for both. No change to the browser request helps, so the helper has to call the Claude API from its own back end.